**Salim Jernite on what Claude and Claude Code do for Fountain**

Salim Jernite, Chief Product Officer at the frontline workforce management platform Fountain, said "Claude enables real-time candidate screening, automated document generation, and sentiment analysis at a scale that wasn't possible before." In Anthropic's case study he also described faster internal development: Fountain's team, partnering with Anthropic, uses AI tools like Claude Code and can launch production-ready features in days instead of weeks.